**Q: If I drop Markdown files into my plugin's `commands/` folder, Claude Code picks them up by itself, right? Even in subfolders?**

Right on both counts. According to the plugin-dev command-development skill, plugin commands are discovered automatically from the `commands/` directory. The file name becomes the command name, and a label shows which plugin it belongs to.

For a plugin called `plugin-name`:

- `commands/foo.md` becomes `/foo`, labeled `(plugin:plugin-name)`.
- `commands/bar.md` becomes `/bar`, labeled `(plugin:plugin-name)`.
- `commands/utils/helper.md` becomes `/helper`, labeled `(plugin:plugin-name:utils)`.

The subdirectory `utils` shows up in the label as a namespace, while the command itself is still `/helper`.